The Outcome grader is described by the launch-your-agent skill as the thing Claude Managed Agents adds beyond the brain (model and harness), the hands (sandboxed environment) and the session (event log). It is fed by the interview questions on what "done" means and what evidence supports it, labeled Q2 and Q2b. Because of the grader, the skill's build kit handles `outcome.md` and the `evals/` folder as first-class files instead of folding them into prompt text.